The account-intelligence breakout of Anthropic's Agent SDK workshop demonstrates that the system prompt sets how deeply an agent investigates. On account A-2201, a prompt that says "summarize health" gets a summary, essentially a dashboard readout of positive usage figures. A prompt that says "check the playbooks" sends the agent to the churn-signals playbook, where it finds the rule that an executive sponsor's departure trumps usage metrics.